A parser for Claude Managed Agents (beta) events has to cope with tool calls that name no policy. An old event showing `"ask"` in `evaluated_permission` should be read as `always_ask`, and one showing `"allow"` as `always_allow`, because it predates the policy record. An event showing `"deny"` with no policy record comes from a call to a tool not enabled in the session, refused without any policy evaluation; with async tools, separate rules govern which such calls get an event. The absent field in both situations is `evaluation`.